**Choosing between a cloud and a self-hosted environment for a recurring Claude agent that works on a GitHub repo. Does the choice limit what I can attach?**

It does, and the repository decides it for you. A scheduled deployment in Claude Managed Agents (beta) optionally accepts files, GitHub, memory stores and vaults, but `file` and `github_repository` resources require a cloud environment. An agent that needs the repo attached as a resource therefore has to target a cloud environment.

Memory stores are more flexible, since a deployment that targets a self-hosted environment can attach them too. The route is narrower there: the deployment form in the Claude Console does not currently offer memory stores for self-hosted environments, so you attach them through the API or the SDK.